**Troubleshooting: Go SDK for Claude Models on Google Cloud (Anthropic managed)**

These entries cover the beta Go client for the Anthropic-operated Claude API reached through a Google Cloud project.

**The build fails after adding the Google Cloud client.** Check for mixed module paths. The Go SDK has a `/v2` path and a bare path without that suffix, and a project importing from both does not compile. Pick one and use it for every import.

On `/v2`:

```bash
go get github.com/anthropics/anthropic-sdk-go/v2
```

```go
import "github.com/anthropics/anthropic-sdk-go/v2/googlecloud"

client, err := googlecloud.NewClient(ctx, googlecloud.ClientConfig{})
```

A project that remains on the bare path runs `go get github.com/anthropics/anthropic-sdk-go` and imports this instead:

```go
import "github.com/anthropics/anthropic-sdk-go/googlecloud"
```

**The project is on the bare path with an old release.** Using this platform from the bare path takes v1.83.0 or later. Upgrade if the version is lower.

**The constructor's result is assigned to one variable.** `googlecloud.NewClient` returns two values, a `*googlecloud.Client` and an error. Receive both, as the snippet above does, and handle `err`.

**Requests that used to succeed are rejected after a major upgrade.** The newest major versions of the SDKs send API version `2026-10-21`, which rejects some requests older code produces. The latest release is still the recommended one, so update the affected requests.

**Traffic goes to a host containing `aiplatform`.** A host such as `aiplatform.googleapis.com` belongs to Vertex AI, the separate Google-operated offering, whose Go client name contains `vertex`. The Anthropic-managed offering uses `googlecloud` and the host `claude.googleapis.com`.